**Writing a history-pruning function. What rule should it apply at `compaction` blocks when some tool calls are async?**

**Answer:** For threshold compaction (`compact_20260112`) on the Claude Messages API, drop the messages before a block only if the block has a summary and no async call was running at it. A call counts as running when its latest result before the block has `status: "running"`.

If one was running, keep those messages, even after the call ends. Without them, a request containing a later result of that call returns a 400 error. Once a later `compaction` block has a summary and no call running at it, everything before that later block can go. Dropping also undoes any `tool_addition` or `tool_removal` block among those messages. Requests that send `thread` have additional limits.